A setup script at a translation agency stops early. It looks for the company's default place to store Claude add-ons, finds none, and exits before uploading the glossary helper. The developer starts hunting for a way to create that place by hand.

No such step is needed. In the Plugins API for Claude Enterprise organizations, the default destination is the library marketplace. A marketplace is a container of plugins, and the library marketplace is the organization-owned one with source `manual` that receives uploads when no marketplace is named. It is created the first time something is uploaded to it, which explains why it was missing.

The developer drops the check and calls `POST /v1/organizations/plugins` without naming a marketplace, with an Enterprise Admin API key that has `write:plugins`. To read the plugin back afterward, the key also needs `read:plugins`, because `write:plugins` does not grant reads.